In Anthropic's claude-for-legal repository, the litigation-legal plugin's brief-section-drafter skill sets a structural rule for the argument portion of a brief: each section carries one argument. The wording is direct: "One argument per section. If it's really two arguments, it's two sections." When Claude drafts under this skill and finds that an apparently single argument actually contains two, the instruction is to divide the material into two sections.